Deletions and other destructive actions matter when an AI assistant can change a workspace of voice agents as well as read its data. One connector in the Claude marketplace has both abilities: it reads workspace data and can make changes on behalf of the user. According to its listing, destructive actions are clearly marked and confirmed. The connector is the one for Synthflow, the service for AI voice agents that handle phone calls.